A museum's collections technician, Henrik, notices that every test question he wrote for a language model's archive-lookup tools is answered in a single call. He suspects the test is too easy to reveal anything.

The MCP Server Evaluation Guide in Anthropic's mcp-builder skill says questions for an MCP server, which gives an LLM its tools, must require deep exploration and "must be DIFFICULT." It suggests considering multi-hop questions, which break into multiple sub-questions and need sequential tool calls, with each step benefiting from information found earlier. Questions may also require paging through multiple pages of results, or querying old data (1-2 years out of date) to find niche information. Henrik rewrites one question so the LLM must first identify an exhibition that closed the previous year, then page through its loan records, and finally find who signed for one particular object.